Tomasz, a front-end contractor, sees that his automated security job was refused permission to run the project's tests. The tests also depend on an environment setting that the job defines.

Both problems have inputs in the Claude Security plugin's GitHub Action. When the classifier in Claude Code's auto mode denies a test command, an allow rule goes in `claude_args`, whose arguments are added after the action's own. More job variables for the tests are named in `scan_variables`, separated by spaces or line breaks:

```yaml
        with:
          claude_args: --allowedTools "Bash(npm test:*)"
          scan_variables: NODE_ENV
```

Not every rule survives: Claude Code drops some, such as `Bash(npm run:*)`. Tomasz also keeps secrets out of the list, because `scan_variables` must name no secret.